Perplexity, the conversational answer engine, used three Claude models according to Anthropic's customer story about the company: Claude 3.5 Sonnet, Claude 3 Opus and Claude 3 Haiku. Employing these different models let Perplexity optimize cost, performance and accuracy for both free and paid users. Anthropic's story also said the capabilities of the three models allowed Perplexity's team to add new features and functionality to the platform without compromising on cost.